**Questions from a Team Lead About Knowledge Work Plugins**

*Anthropic's anthropics/knowledge-work-plugins repository has no plugin for one of our roles. Can we make one?*

Yes. For roles and workflows that the repository has not covered yet, its README gives two options. One is to use the `cowork-plugin-management` plugin. The other is to follow the structure shared by every plugin:

```
plugin-name/
├── .claude-plugin/plugin.json   # Manifest
├── .mcp.json                    # Tool connections
├── commands/                    # Slash commands you invoke explicitly
└── skills/                      # Domain knowledge Claude draws on automatically
```

*Where does knowledge about our own company go?*

It goes into skill files, the part of a plugin that encodes domain expertise, best practices and workflows. Your terminology, your org structure and your processes are the three kinds of company context that the README names, and placing them there is meant to let Claude understand your organization.

*What does Anthropic say leaders gain from this work?*

The README claims that Claude becomes a cross-functional expert as a team builds plugins and shares them. Whatever context the team has defined is baked into every relevant interaction. The stated result is that leaders and admins "can spend less time enforcing processes and more time improving them."

*Once our plugin is ready, do we open a pull request?*

No. The repository hosts only Anthropic's own plugins, and pull requests to it are not actively maintained. The place to submit your own plugin for publication is claude.ai/directory/manage.